A legal-research startup adds a new court website to its agent's list of permitted sites for web search. The next attempt to start a Claude Managed Agents session is rejected with a 400 error, although the agent worked an hour earlier. The environment uses `limited` networking.

Two lists have fallen out of step. `allowed_domains` sits on a web tool (`web_search` or `web_fetch`), and `allowed_hosts` belongs to the environment. With `limited` networking, creating a session fails with a 400 error when an enabled web tool's `allowed_domains` has an entry that is not within `allowed_hosts`. A session update that adds such an entry fails the same way.

There are two ways to fix it: add the court's host to `allowed_hosts`, or remove the entry from `allowed_domains`. Adding the host also opens it to the sandbox.